**Q: If Claude forks the conversation in Claude Code and the fork starts editing code, is there a way to keep those changes out of my working checkout?**

Yes. When Claude spawns a fork through the Agent tool, it can pass this parameter:

```text
isolation: "worktree"
```

With it, the fork's file edits are written to a separate git worktree instead of your checkout. A fork is a subagent that inherits the entire conversation so far, including the parent's tools, so worktree isolation controls where its edits end up.

The parameter is optional, and it belongs to Claude's Agent tool call: Claude is the one that passes it when spawning the fork.